One setting on a Claude Tag Slack workspace is null every time it is read, for two reasons: channels alone store it, and it is never handed on by any settings level. It concerns Claude's way of taking part in a channel, and its schema lists `thread`, `mention_only`, `automatic` and `always_awake`. That setting is `settings.reply_mode` in `anthropic_beta_claude_tag_slack_workspace`, a data source of the Anthropic Terraform provider.

```hcl
output "workspace_reply_mode" {
  value = data.anthropic_beta_claude_tag_slack_workspace.main.settings.reply_mode
}
```